For three weeks, a freelance bookkeeper has put every new client request into the same Claude Cowork chat, and her allowance seems to run out sooner than it used to. Anthropic's July 16, 2026 article on using Claude Fable 5 in Claude Cowork describes a possible cause. To stay caught up, Claude reads the whole conversation again with every new message, so a long conversation may use more of her usage.

Anthropic recommends starting new tasks in a fresh conversation, so the next client's request belongs in a new chat. There is a second place to look as well. Scheduled tasks, the recurring jobs that Claude runs on its own, also count toward the usage limit. She should check hers occasionally and turn off any she no longer needs.